**Why an Admin received an email about an ended connection**

When a customer's Admin and Billing members get an email from Anthropic saying that an app's connection ended, there are just two possible causes. Either someone in their organization unlinked the app, or the app's back end ended the connection through the API. For an unlink by the customer, the message won't identify the member responsible. No other kind of ending triggers such a message in Linked billing, the beta Claude Platform feature under which a customer's organization pays for an app's Claude API requests.